A data engineer has been asked to review the configuration that a trial forecast produces, and he wants a checklist of what should be in it. In Anthropic's Clinical Trial Forecast skill, the forecast_scope.md prompt has Claude write project.json, the file that tells later steps about the trial, the indication, the report and the model. It has eleven top-level fields:

```
title
scope_label
public_thesis
focal_trial
indication
target
asset
report
simulation
registry
notes
```

The `title` names the trial, the drug and the indication, and `scope_label` is one line naming the drug's mechanism class and the indication. `focal_trial` holds `nct_id` and `name`, while `target` holds the biological target's `name` and `aliases`. `notes` is a short paragraph on how Claude read the request. Claude must return JSON matching the project schema exactly.